Mei designs email signatures for a law school's admissions staff. Her developer is building an app that pastes each signature into the message a staff member is composing in Zoom, and Mei asks whether any markup she writes will do.

Not any markup. The Zoom Mail reference in the partner-built Zoom plugin for Claude (anthropics/knowledge-work-plugins repository) says that HTML a Zoom Apps SDK mail plugin inserts into the Zoom Mail editor must comply with Tiptap specifications. A mail plugin is an app that runs inside the Zoom Mail tab, and a signature manager is one of the use cases the reference lists. The insertion into the active mail composer goes through `insertContentToMailActiveEditor`, where `sdk` is `window.zoomSdk`:

```javascript
await sdk.insertContentToMailActiveEditor({
  html: '<p>This content will be inserted into the email body.</p>'
});
```

Whatever Mei designs has to meet Tiptap's HTML specifications before it goes in that `html` field.